**Worked example: checking whether the Kolena plugin fits a task**

Suppose an analyst already signs in to Kolena and has Kolena Agents there. She has several documents to put through those agents and would like to do it from a conversation. While browsing the Claude plugin marketplace, she finds a plugin called Kolena and compares its listing with her questions.

*Can she start the work from a conversation?* Yes. The listing says the plugin runs documents through a user's Kolena Agents from a conversation, which matches her first step.

*Can she see what happens after the documents go in?* The plugin is described as letting users follow processing and then read the results, so the middle and the end of her task are covered along with the start.

*Whose access does it use?* Hers. The description ends with the words "using your own Kolena sign-in and permissions," so the analyst would be working under her existing Kolena login and the permissions she holds in Kolena.

*Who built it?* The marketplace entry credits Kolena as the maker. Anthropic is not named as the author, though the entry is marked "Anthropic verified."

Her task of submitting documents, tracking their processing and reading the output lines up with the three activities that the Kolena plugin's listing describes.